A shell script at an open-source charting project stitches several Terraform outputs into a request for starting the project's bug-fixing agent, and the stitching breaks whenever someone adds a field.

A tidier pattern exists in the `anthropics/terraform-provider-anthropic` GitHub repository. Its `managed-agents/coding-agent` example, under `examples/`, renders the whole request body for a Managed Agents session as one output named `session_request`. In a configuration that defines that output, this command prints the body:

```bash
terraform output -raw session_request
```

The printed body can be passed to the SDK's method for creating a session. That step happens outside Terraform because sessions aren't resources in the Anthropic Terraform provider (`anthropics/anthropic`). A session needs the agent's `id` and the `environment_id`, and it can also name the agent's `version`, the `vault_ids`, and memory stores to mount as `resources`.